**Q: My app sends a looping GIF of a UI glitch to the Claude API, but the glitch only appears near the end of the loop. Will it be seen?**

No. The Claude API uses only the first frame of an animated GIF sent as an image, so a glitch that appears later in the loop is not part of the input. Capture the moment you care about as a still image, such as a PNG, and send that.

Token counts match this behavior. Anthropic's cache duration measurement used an issue-triage job containing one animated GIF. For the Claude Sonnet 5.5 run on September 24, 2026, the GIF was replaced with a PNG of its first frame, and the two counted as the same number of input tokens.